For an inventory dashboard, Yuki stores JSON records pulled from several Anthropic organization lookups in one table. She has been guessing each record's kind from its field names, and she wants to label properly the ones that describe how an outside identity gets in.

Those records come from the Claude API's beta Get Federation Rule endpoint, `GET /v1/organizations/federation_rules/{federation_rule_id}`. What it returns is a `BetaFederationRule` object: an authorization rule that binds an external OIDC identity to Anthropic. The example 200 response states its kind in the `type` field, shown in this excerpt:

```json
{
  "id": "fdrl_01SDCCSbTxrXDpWc1phhtcfK",
  "name": "prod-deploy-pipeline",
  "type": "federation_rule"
}
```

Yuki can read the top-level `type` and tag the record when it is `"federation_rule"`. The nested `target` object has its own `type`, `"service_account"`. Her fetch job must authenticate with an `org:admin`-scoped OAuth access token, since Admin API keys are not accepted.